Asking Claude about a PDF or text file already stored with the Files API takes a user message with two blocks: one for the question and one pointing at the file. In the Anthropic Python SDK (0.124.0 or later for `client.files`), the pointer is a block of type `document` with a `file` source holding the `file_id`.

```python
uploaded = client.files.upload(file=Path("contract.pdf"))

response = client.messages.create(
    model="claude-opus-5-6",
    max_tokens=16000,
    messages=[{
        "role": "user",
        "content": [
            {"type": "text", "text": "What is the termination clause?"},
            {"type": "document", "source": {"type": "file", "file_id": uploaded.id}},
        ],
    }],
)
for block in response.content:
    if block.type == "text":
        print(block.text)
```